**Blameless retrospective: the Linked billing demo that stalled twice**

*Background.* Our team is adding Linked billing, the Claude Platform OAuth feature that lets a customer pay for Claude usage in our product through their own Claude organization. We scheduled a demo with a pilot customer while our OAuth app, which is our product's registration with Anthropic, was still unpublished.

*What was supposed to happen.*

1. Their engineer clicks the Link your Claude organization button in our product.
2. Our back end redirects the browser to Claude's approval page on `auth.claude.com`.
3. The engineer signs in and approves our app.
4. The browser comes back to our back end carrying a one-time code.
5. Our back end exchanges that code for the connection ID and OAuth tokens.

*First cause.* The engineer held neither the Admin role nor the Billing role in the pilot's organization. Only those two roles can approve an app, so step 3 was never possible for him. We had thought about roles only on our own side, where an Admin of our organization had created the app in the Claude Console.

*Second cause.* The pilot's finance lead, who has the Billing role, tried next and still could not link. Until an app is live, only its test users can link it, and nobody had added her.

*Corrective order of work.* We add the test customer's approver as a test user first, link and bill that customer second, and test and publish the app last.

*Standing risk.* Claude Platform OAuth is a Beta Service. Its endpoints, parameters, and behavior can change during the beta, and it might not be suitable for production use, so we will rerun the whole sequence before each future demo.